**New to this. Which computers can join an Enterprise Admin Console deployment, and is the Claude Desktop version we installed a while ago good enough?**

Update it first. Before the first user signs in, devices must run the latest Claude Desktop release. The platforms are macOS, Windows, and Linux, with Linux in beta. The second requirement is network access: each device must be able to reach the required hosts. Those are the hosts on the Firewall rules list plus the ones that the Enterprise Admin Console adds, such as `api.anthropic.com` at every launch and while the app runs, and a set of sign-in hosts that includes `claude.ai`. Check both the app version and the network path ahead of onboarding.